Claude Code cloud sessions see only the repository. They run on a cloud VM and don't use your local configuration. When a task depends on your local config, tools, or environment, two alternatives fit better: running Claude Code locally, or using a local session with Remote Control, which adds chatting from claude.ai or the mobile app. In both alternatives the code runs on your machine, your local config applies, and network access goes through your machine's network.